Sixteen Claude models can adjust their plan between tool calls, with no beta, in the Messages API on Amazon Bedrock (bedrock-runtime). The Mythos options are Mythos 5.1 and 5.2. The others are Haiku 5.5; Sonnet 4.6, 5, 5.5 and 5.6; Opus 4.6, 4.7, 4.8, 5, 5.5 and 5.6; and Fable 5, 5.1 and 5.2. For Claude Haiku 4.5 and Claude Opus 4.5, this feature, interleaved thinking, is in beta and works only alongside extended thinking, which is deprecated.